**The first object arrived at 14:00: when can testing end?**

Suppose you attached a customer-owned bucket under Enterprise Frontier Safeguards (beta) and the first new object landed at 14:00. Keep to test requests without sensitive data until 14:10. The 10 minutes are counted from that object, and they exist because the change reaches Anthropic's servers at different times. Until the attach takes effect, a workspace that previously lacked a safety data bucket might have its Sealed Safety Data written to Anthropic-managed storage.